**Why each effort level gets its own session**

A cost comparison across Claude API effort levels is only meaningful if cache behavior is not disturbed by the test itself. Switching levels inside one running session does disturb it, because the prompt cache is invalidated at the switch and the measured cost is skewed. The setting responsible is top-level effort, sent as `output_config.effort`. To avoid the distortion, test `low` in one session, `medium` in another, and so on for every level being compared.